**Five arguments that produce a PowerPoint file**

Five keyword arguments are enough to have Claude build a slide deck through the Messages API in Python: a model that supports the code execution tool, a token limit, the Skill list, the user's request, and the code execution tool.

```python
client.messages.create(
    model="claude-opus-5-6",
    max_tokens=16000,
    container={"skills": [{"type": "anthropic", "skill_id": "pptx", "version": "latest"}]},
    messages=[{"role": "user", "content": "Create a presentation about renewable energy with 5 slides"}],
    tools=[{"type": "code_execution_20260521", "name": "code_execution"}],
)
```

Here `client` is a Claude Python SDK client that has already been set up. The presentation expertise comes from the Anthropic-managed Agent Skill named `pptx`.